**Decision guide: stepping back from Claude Academy**

Claude Academy offers several ways to pull back, and they differ sharply in what is lost.

**You want one course off your enrolled list.** Go to the course page and choose "Withdraw from course". Your progress is kept, so if you enroll again you pick up where you left off.

**You want fewer emails.** There is no setting to change. At present Academy sends a single email, a completion notification that arrives when you earn a completion badge (the credential for passing a course's quizzes). Since it is a transactional record of that credential, it cannot be unsubscribed from.

**You want your learning record gone but want to keep using Claude.** Click your avatar in the top right, choose Settings, then choose "Delete your Academy data". Your Claude account remains. Your enrollments, progress, activity, quiz attempts, and completion badges are removed permanently, and any badge links you have shared stop working. Nothing changes on Skilljar, the platform that hosts Anthropic's old course site.

**You want to close your Claude account altogether.** Academy data is deleted along with the account. Save any badges you want to keep before you do this, by opening each one on Your learning and choosing Download PDF.

Withdrawal suits a pause, because re-enrolling restores your place. The "Delete your Academy data" option is permanent.